**Why no configuration dialog appeared during an in-session plugin install**

A Claude Code plugin can declare `userConfig` options and still install without asking for any values. What triggers the dialog is an unset option that is marked `required` and lacks a `default`. An optional option, one that has a default, or one already set doesn't meet that condition. This applies to both in-session routes, the Discover tab in `/plugin` and the `/plugin install <plugin>` command.